Effort level is how long the model thinks before it answers. Shahboz Ibragimov, a business development representative on Anthropic's Japan team, sets it for each agent in his Nakama fleet on Claude Managed Agents separately from the choice of model. He raises it only where the reasoning is hard, and his example is the customer email replies drafted by the agent Henji.